Is live traffic still coming from the range that is about to be swapped out? If so, the usual read-then-replace routine of the Claude Admin API's IP allowlist feature (beta) is not the path to take. That routine fits edits such as adding an address or removing ranges that are no longer used. Replacing a range that is in use calls for the IP allowlist's dedicated procedure for moving traffic to a new range.